Nonessential background traffic is the set of requests Claude Code makes outside the gateway path, even while an LLM gateway (an organization's proxy to the model provider) carries the model requests. It includes version checks, telemetry, release notes, and similar requests, sent to Anthropic and to third-party services such as GitHub. On a network that only allows egress to the gateway, these requests fail and can appear as blocked connections in egress monitoring.